`mcp_servers` and `skills` extend an agent in Claude Managed Agents (beta) in different ways. The `mcp_servers` field lists MCP servers, which provide standardized third-party capabilities. The `skills` field lists Skills, which supply domain-specific context with progressive disclosure. Both fields are optional, and an example agent created without them shows each as an empty array in the response.